`Metric.label` supplies the display name of a grading criterion in a hillclimb eval report, the `report.html` rendered from a hillclimb/v2 `state.json`. When the field is left out, the metric's `id` stands in for it. The recommended maximum is 14 characters: the legend has limited width, and text that runs longer is truncated with an ellipsis.

```json
{ "id": "citation_correctness", "label": "Citations", "kind": "float" }
```

Here the nine-character label fits the guideline, while the 20-character `id` would not.